High autonomy plus strength in memory, knowledge work and long-horizon agentic tasks describes two models in the Opus 4 series, each with 1M tokens of context. The older one, Claude Opus 4.7, is strong on vision too. The newer one is the most capable of the series, writes more clearly and warmly, and charges standard Claude API prices with no premium for long context. That newer model is Claude Opus 4.8.